**Where does a Helm install of a Claude Enterprise MCP tunnel keep its CA? I expected `tunnel-ca`, but we don't have that Secret.**

`tunnel-ca` holds your own certificate authority (CA). The CA and server certificate stored by setup are in the `mcp-tunnel` Secret. The others are `tunnel-connect` (connect token), `tunnel-setup` (setup token), and `tunnel-tls` (your own server certificate). Names can differ, because a name changes when you replace a connect token or your own CA. When removing an install, list what actually exists, then change the delete command to name each Secret that you found for a token, a CA, or a certificate, along with `mcp-tunnel`:

```bash
kubectl -n mcp-tunnel get secrets
kubectl -n mcp-tunnel delete secret mcp-tunnel tunnel-connect
```

Run both against the departing install only.